**Q: More context is always better, right? I was going to tick every folder in the repo for my Claude project.**

Not with Claude's GitHub integration, where a strategic selection is the recommended practice. "Configure files" is the icon in a Claude project that controls which files and folders of a repository Claude analyzes. Use it to include the key files and directories that are central to your current task or project, and leave out the ones that aren't needed.

There are two reasons to trim. Skipping unnecessary files keeps the content within token limits, and it maintains focus on the code that matters. For example, when working on a login bug, select the directories involved in login and omit unrelated ones.